**Continuing a cut-off Claude Fable 5 answer on Claude Opus 4.8**

Adding partial text as an assistant prefill is normally not permitted in a Claude Opus 4.8 request. An exception exists for client-side fallback: when Claude Fable 5 was blocked by a classifier after output had started streaming, the retry on Opus 4.8 can include that partial output as a prefill and resume from its end. The blocked response signals this permission in `stop_details` with `fallback_has_prefill_claim: true`, returned alongside the `fallback_credit_token`.